So that no reader takes maintenance data to be live, the dashboard's freshness banner has to label maintenance as an export-sourced input whenever neither Limble nor another CMMS (computerized maintenance management system) connector is live. Beyond that, the loss is rated negligible by the skill that sets the rule, because a batch run overnight already suits an export cadence and the maintenance rows come in the scheduled drop alongside planning and production. That skill is `morning-plant-pulse`, from Anthropic's Claude for Manufacturing plugin.